Transcription, voice analysis, and recording of Zoom conversations depend on access to live audio. A developer's backend can receive that audio as PCM (L16), G.711, G.722, or Opus. Those are the audio formats that the partner-built Zoom plugin's `zoom-rtms` skill lists for Zoom's live media service, Realtime Media Streams (RTMS).